For ordinary business workflows the model was Claude Sonnet 4.6, and for complex, multi-step reasoning users had the option of moving up to Claude Opus 4.6 with extended thinking. That was the model arrangement inside Tasklet, the business automation startup, when Anthropic published its case study, and no LLM call in the product went to anything other than a Claude model.